**Internal help desk ticket: second organization lacks EFS**

**Request.** Our main organization has Enterprise Frontier Safeguards (EFS, beta on Claude Platform). The linked tooling organization doesn't, although it processes no protected health information (PHI). How do we fix this?

**Reply from the platform team.** Sign in to the Verification Portal (portal.anthropic.com) and scroll to the end of its **Enterprise Frontier Safeguards** page. Click **Change** and answer the PHI question. If **Change** or the question is missing, the Anthropic account team is the next stop.

Answer carefully. You can't remove the record that an organization doesn't process PHI yourself, so a correction has to go through Anthropic support. There is also a case where you must not answer **No**: a company with both a Business Associate Agreement (BAA) and Legacy Zero Data Retention (ZDR) keeps the no-PHI record off its current organization, since that organization might already hold PHI.

**Follow-up.** Could anything else be blocking it?

**Reply.** Check three things.

- *Eligibility.* An organization that Anthropic hasn't approved must apply. The portal card reads **Apply** if that is still to do, and **View** if the company applied and is awaiting a decision.
- *HIPAA readiness.* EFS is unavailable to an organization that has it turned on.
- *Other programs.* Some Anthropic access programs can't be combined with EFS, so tell the account team or support which ones our organizations use. The Cyber Verification Program is compatible.

While you are in the portal, leave the use question alone unless the use really changed. Going from **Customer use** back to **Internal use** requires support, and support also handles some switches to **Customer use**, including for organizations whose company accepted the terms.